**Q: Our engineers want to plug all kinds of tools into Claude Code, and I'd rather not say no to everything or have them go around us. How do we handle that?**

Create an internal "app store" of pre-approved MCP servers. MCP servers use the Model Context Protocol, Anthropic's open standard for connecting AI models with external data sources and tools, to add context and functionality to Claude Code. Anthropic's guide "Scaling agentic coding across your organization" calls this a curated integration marketplace and recommends that each tool come with security assessments, approved use cases, and implementation guidelines. According to the guide, such a marketplace prevents shadow IT adoption while enabling innovation.